**I freelance on my own and have never written code. I assumed CodeWords was aimed at engineering teams. Is it?**

No, freelancers are among the users CodeWords is meant for. The AI workflow automation platform, which Agemo built with Claude, serves non-technical professionals who work in operations, marketing and administrative roles at startups and small businesses. It also serves solopreneurs, meaning people who run a business alone, and freelancers who need powerful automation tools. The common thread across these groups is that they want to automate workflows without technical skills, and CodeWords lets them do it through conversational AI chat.